**Q: I saw a 26.7% score for Claude Sonnet 5 on CSV questions. That seems awfully low. What were the test conditions?**

That figure is for data placed directly in the context. On August 19, 2026, Anthropic put a 1,862-row slice of a public liquor-sales CSV in the prompt and asked 25 aggregate questions. Claude Sonnet 5 got 6, 7, and 7 right over three runs, a mean of 6.67, or 26.7%.

Grading was exact match against ground truth computed with pandas. Three settings applied to the runs: thinking was disabled, output was capped at 4,000 tokens, and prompt caching was off. Thinking was disabled because the in-context setup cannot complete at the default. Keep those conditions attached whenever you quote the number.